**Seeing the full output behind a shortened message**

When a `!` shell command's output appears cut short, or it is still running and shows a progress row, clicking it reveals more in Claude Code v2.1.257 or later. A dim `Message from @<sender>` line opens with a click too, provided the sender is a teammate or another agent in the session. Tool results behave likewise: the call and its result open together and close on the next click. Messages with nothing hidden don't respond. This click-to-expand behavior is a feature of fullscreen rendering, the Claude Code CLI's research preview renderer.